**Is there anything cheaper and faster than Claude Sonnet 5.6?**

*I thought Sonnet was the budget option in the Claude lineup. A colleague says there's something below it. True?*

Your colleague means Claude Haiku 5.5. Its pricing starts from $0.10 per million input tokens and $0.50 per million output tokens, against $2 and $10 for Claude Sonnet 5.6. On comparative latency, Haiku 5.5 is rated Fastest while Sonnet 5.6 is rated Fast.

Two differences deserve a check before you switch. The reliable knowledge cutoff, the date through which a model's knowledge is most extensive and reliable, is June 2026 for Haiku 5.5 and October 2026 for Sonnet 5.6. Thinking on Haiku 5.5 is listed as Adaptive, whereas Sonnet 5.6 is listed as Adaptive (always on).